Before approving a change, the editor of a trade newsletter has one worry. Her team drafts summaries with Claude Fable 5.2, a colleague wants to make the replies arrive quicker, and she suspects that quicker means a weaker model and sloppier drafts.

The option her colleague has in mind is Fast mode, which Anthropic announced for Claude Fable 5.2 on November 9, 2026. According to Anthropic, "It's the same model with a faster setup, so quality doesn't change." The reasoning is that no different model is swapped in: Claude Fable 5.2 still writes the text, and only the setup that runs it is faster, with output sped up by as much as 2.5 times. The statement about unchanged quality is Anthropic's own. Fast mode has its own price of $16 per million input tokens and $80 per million output tokens.